Changing a visual element such as a color scheme across several Grafana panels at once is a job that can be handed to an AI assistant. So can repairing a problematic panel, moving between Grafana views and querying metrics. Specialized tools for these actions are used by Grafana Assistant, the multi-agent assistant that Grafana Labs powers with Claude.